Luis writes a desktop assistant for accountants. His workaround for changing server functions is a "Reload" button, which users forget to press, so the language model works from an old list.

The Model Context Protocol (MCP) describes a pattern that handles this without the user. An AI application that uses MCP keeps a notification stream open for the changes it cares about. When a notification arrives, the application immediately refreshes its tool registry (its record of available tools) and updates the capabilities available to the LLM.

For protocol version 2026-07-28, Luis opens the stream with `subscriptions/listen` and `"toolsListChanged": true`. Each `notifications/tools/list_changed` message triggers a `tools/list` request, whose result goes into the registry and on to the model. The server needs `"listChanged": true` in its tools capability, and because notifications may be lost across reconnects, Luis also polls.